**Text watermark: a condition to watch in OpenAI SDK requests**

The text watermark carried by text that Claude generates can be affected by sampling settings in the OpenAI SDK compatibility layer. Whether it is affected depends on the model. When a request sets `temperature` or `top_p` to something other than the Claude API's default, the resulting text might lack the watermark. Applications relying on it should leave both parameters out.